"Cleared" is the state that a turn-scoped system message (`role: "system"` with `clear_at: "next_user_message"`) enters once a later user message exists in the Messages API `messages` array. A cleared message stays in the array, renders nothing to the model, and costs no input tokens. This holds on the request that adds the user message and on every later request. Turn-scoped messages are in beta and need the `mid-conversation-system-clear-at-2026-08-21` header.